**Q: My script calls the Claude API's telemetry destination test endpoint and gets a 200, so the destination accepted the test span. Correct?**

Not necessarily. `POST /v1/organizations/telemetry_destinations/{destination_id}/test` responds with 200 whether or not the destination answered with a 2xx status, so the HTTP status alone does not tell you the outcome.

The outcome is in the response's `result` field, a `TelemetryDestinationTestResult`. Its type is `success`, or its type is `failure` and the reason appears in `error`. Your script should check the type of `result`, and when it is `failure`, read `error` to learn why the test did not succeed.